Children using a bedtime-story generator grow restless because nothing happens until Claude has written the entire tale. The Java program is simple and blocking, and its author wants to handle the story piece by piece, then learn when it is over.

Streaming in the Anthropic Java SDK fits: each chunk of the response can be processed as soon as it arrives, with no wait for the full reply. On a synchronous client, open the stream in a try-with-resources statement and iterate over `streamResponse.stream()`.

```java
AnthropicClient client = AnthropicOkHttpClient.fromEnv();

MessageCreateParams params = MessageCreateParams.builder()
    .maxTokens(1024L)
    .addUserMessage("Tell a story about a sleepy otter")
    .model(Model.CLAUDE_OPUS_5_6)
    .build();

try (StreamResponse<RawMessageStreamEvent> streamResponse =
         client.messages().createStreaming(params)) {
    streamResponse.stream().forEach(chunk -> {
        IO.println(chunk);
    });
    IO.println("No more chunks!");
}
```

The line after `forEach` runs once the chunks are exhausted, so end-of-story logic belongs there. Before JDK 25, substitute `System.out.println(...)` for `IO.println(...)`.